# Code review: a Claude Tag channel update body

A teammate wants to give a Slack channel new instructions through Update Slack Channel in the Claude Tag API (beta, Claude Enterprise organizations only), leaving everything else alone. The proposed body:

```json
{
  "settings": {
    "instructions": "Summarize incident threads on request.",
    "model": null,
    "environment_id": null,
    "reply_mode": null
  }
}
```

**The `null` values are changes.** Sending `null` clears a setting so that the channel inherits it again, which would drop the channel's model and environment. The reply mode and a restricted pool have their own clearing rules, so `null` there needs separate thought. Leaving a setting out is what keeps it unchanged:

```json
{
  "settings": {
    "instructions": "Summarize incident threads on request."
  }
}
```

**Validate the text first.** Blank instructions clear the setting, so an empty form field would erase the guidance that Claude reads in every session. The upper limit is 8,192 characters once leading and trailing white space is trimmed.

**Expect no partial saves after a refusal.** One refused value means that none of the request's settings is stored. With Set Up Slack Channel, the channel itself remains set up after such a refusal.

**Handle `409`.** A concurrent change can cause this conflict error. It usually indicates that nothing was stored, so the caller shouldn't report success.

**Check names when porting to an SDK.** Go and C# use `Settings`, with `Enabled`, `Instructions`, `Model`, `EnvironmentID`, `GuestPolicy` and `ReplyMode`. Java and PHP share `guestPolicy` and `replyMode`, but Java writes `environmentId` and PHP writes `environmentID`.